**Q: I assumed the Claude Tag Bundles endpoints were generally available to any organization. Is that right?**

No, on both counts. The whole Claude Tag API is in beta, and that includes the endpoints for Bundles, the named sets of access that you attach to Slack channels and workspaces. Its beta header is `experimental-claude-tag-2026-10-21`. Access is limited too: an organization has to be on Claude Enterprise to use the API. In the Python SDK, the Bundle methods sit under the beta namespace:

```python
client = anthropic.Anthropic()

bundles = client.beta.organization.claude_tag.bundles.list()
```